**I need mock responses for unit tests of our Claude billing error handler. What should the fixtures contain?**

For Claude Platform OAuth linked billing (beta), a refusal on `/v1/messages` has this shape:

```json
{
  "type": "error",
  "error": {
    "type": "billing_error",
    "message": "...",
    "details": {
      "error_code": "linked_organization_spend_limit_reached"
    }
  }
}
```

The specific reason sits in `error.details.error_code`. Add fixtures that lack it too, because the linked billing `401` and `503` errors carry no error code. On `/v1/messages`, your handler has to recognize those two by HTTP status and `error.type`, so a test should prove that it copes when the code is absent.